Quartr is listed as a plugin in the Claude marketplace on claude.com. Its listing carries an "Add to Claude" option and sums the product up in one line: "Financial data and AI infrastructure for company research." The same listing says that Quartr's data comes from public companies, and it names the tools that the plugin provides, among them `search_companies`, `read_document` and `get_financials`.